Listing and reading a member's Teams chats needs only `Chat.Read`. Searching messages across those chats and the member's channels needs a further permission, which also allows reading channel messages when Claude Desktop is version 1.49585.0 or later. An Entra administrator must complete **Grant admin consent** first, whatever the tenant's user-consent policy, or requesting it breaks sign-in for all members. That permission is `ChannelMessage.Read.All`, selected under **Access** for the Microsoft 365 connector in Claude for Government.